**Three mistaken beliefs about Claude Platform resources, corrected**

*"The Cookbook and the Quickstarts are two names for the same collection."*
They are separate resources with separate addresses and purposes. The Claude Cookbook, at https://platform.claude.com/cookbook, contains replicable code samples and implementations. Quickstarts, at https://github.com/anthropics/claude-quickstarts, are applications built with the Claude API that can be deployed. A developer after a sample to reproduce wants the first, and a developer after a deployable application wants the second.

*"Apart from code, Anthropic offers nothing on building for production."*
The use case guides exist for this need. They are in-depth production guides on building common use cases with Claude. Their overview is at https://platform.claude.com/docs/en/about-claude/use-case-guides/overview, and it is the place to begin when a team is planning a production build of a common use case.

*"The API primer and llms.txt are interchangeable, since both are for AI."*
Both are resources for AI ingestion, which means material prepared for a model to read, but they differ in kind:

| Resource | Kind of document | Prepared for |
|---|---|---|
| API primer for Claude ingestion | Concise API guide | Ingestion by Claude |
| llms.txt | Documentation index | Large language models (LLMs) |

The practical consequence is that a developer who wants to hand Claude a brief guide to the Claude API should choose the primer. It was written for that purpose and can be found at https://platform.claude.com/docs/en/claude_api_primer. The index, llms.txt, is the choice when an LLM-optimized index of the documentation is what the task calls for.